**The Firewall allowlist export**

Firewall allowlist (`.txt`) is one of the options in the **Export** menu of the in-app configuration window, the tool for configuring Claude Desktop for third-party inference. It produces a text file intended for the firewall or network team. It sits alongside the other deployment artifacts that the menu generates for a fleet, such as the `.mobileconfig` profile and the `.reg` policy file.